**Claude touched a file outside the approved folders**

While reviewing a local session on his laptop, data engineer Kwame sees that Claude read a plugin's reference file and saved a plan, both outside the folders his administrator approved. He wonders whether the restriction is broken.

It is working as designed. With the key `allowedWorkspaceFolders` set, the listed folders are the allowed roots, and Claude Desktop keeps Claude's file tools in a Code session inside them, apart from these exceptions:

- The file tools can read plugin files.
- In a local session, they can read Claude Code's own plan files.
- In **Plan** mode, they can also write those plan files.

Kwame's session was local and in Plan mode, so both the plugin read and the saved plan fall within the exceptions. For any other file, the app holds Claude's file tools to the allowed roots.